# Troubleshooting Claude's auto-connect setup while testing a connector

Auto-connect is Claude's name for Enterprise Managed Auth, which signs an organization's users in to an MCP connector with identity assertions instead of OAuth consent. It is available on Team and Enterprise plans. These entries are for connector builders.

**The connector has no Auto-connect row.**
Look at the URL of the custom connector you added. If it matches your Connectors Directory listing, the row appears only once Anthropic has marked the listing as supporting Enterprise Managed Auth, or has enabled the feature for your organization. Anthropic marks only Verified listings. Add the server again under a different URL, such as a staging deployment.

**The test has to run at the published URL, and the listing isn't marked yet.**
The organization that owns the listing can do this itself. Add the connector to that organization and open the listing in the developer portal at claude.ai/directory/manage. On the **Auto-connect** card, find **Test in your organization** and click **Set up auto-connect** beside it.

**The setup opens, but there is no Connect button.**
That button starts express admin setup, in which an administrator registers the issuer through one consent screen. Confirm that your authorization server metadata lists the `ema_issuer:manage` scope. If you use Claude's Client ID Metadata Document, also confirm that `token_endpoint_auth_methods_supported` includes `none`.

**The issuer is registered, but the connection fails.**
Under **Connection status**, click **Test connection**. The result identifies the failing step, displays what Claude sent and what came back, and decodes the assertion's claims so that you can compare them with what your server expects.